# Cleaning up after an integration test against Claude Managed Agents (Java SDK)

An integration test that opens a real Managed Agents session leaves objects behind. This recipe uses the beta namespace of the Anthropic Java SDK, `client.beta()`, and assumes that `agent`, `environment` and `vault` already exist. An environment is the configured place that a session runs in, and a vault stores credentials.

## 1. Open the session under test

```java
var session = client.beta().sessions().create(SessionCreateParams.builder()
    .agent(BetaManagedAgentsAgentParams.builder()
        .id(agent.id())
        .version(agent.version())
        .build())
    .environmentId(environment.id())
    .asyncTools(BetaManagedAgentsSessionAsyncToolsEnabledParams.builder().build())
    .addVaultId(vault.id())
    .build());
```

The `addVaultId` line lets this session authenticate to the MCP servers that the agent declares, since the vault holds their credentials. The `environmentId` line makes the session reference the environment, which matters in step 3.

## 2. Remove the session

```java
client.beta().sessions().delete(session.id());
```

The session's ID is the only argument.

## 3. Decide what happens to the environment

All environment operations hang off `client.beta().environments()`. To inspect what exists, `list()` is called with no arguments and `retrieve(...)` with an environment ID:

```java
var environments = client.beta().environments().list();
var env = client.beta().environments().retrieve(environment.id());
```

For an environment created only for this test run, use `client.beta().environments().delete(environment.id())`. It works only if no sessions reference the environment, which is why this recipe deletes the session first.

For an environment that other sessions are still using, deletion is not available. The alternative is `client.beta().environments().archive(environment.id())`, which makes the environment read-only while the existing sessions continue.